**Fallback credit token binding on Bedrock and Google managed Claude**

A fallback credit token is the value that a refused Claude request can return and that a retry redeems for a cache credit, under the beta `fallback-credit-2026-07-01`. On Amazon Bedrock (including bedrock-runtime) and on Claude Models on Google Cloud (Google managed), this token is bound to your caller identity. Those platforms have no workspaces, so the caller identity is what the token is tied to.